Why might a Go program's event loop, the one reading a Claude Managed Agents session's event stream, have to answer an approval request? Because the agent's toolset may run under a policy that lets individual tool calls pause until they get a decision. That policy is named `auto`, and the Go SDK supports it from version 1.72.0. The loop supplies the decision: `deny` whenever the run is unattended, and never a blanket `allow`.